**Q: I figured Bundle names in Claude Tag have to be unique, so I was going to check for duplicates before renaming. Is that required? Any other naming rules?**

Uniqueness isn't required, because another Bundle can have the same name. A Bundle, the named set of access that Claude can use in a Slack channel or workspace, is identified by an ID starting with `capp_`.

In the Claude API's beta Update Bundle endpoint, `POST /v1/organizations/claude_tag/bundles/{bundle_id}`, the name is the optional string `display_name`. It must be a single line, it must not be blank, and it can be up to 200 bytes in UTF-8. Leave the field out to keep the current name.

```json
{"display_name": "Engineering repos"}
```